**Scope of an MCP toolset's permission policy on Bedrock**

The permission policy on an MCP toolset isn't limited to the tools that existed when you set it. In Claude Managed Agents on Amazon Bedrock (beta), MCP tools come from an AgentCore Gateway, and the policy extends to any tools that the gateway adds afterward. With `auto`, the default for MCP toolsets where it's available, those later additions can run without your approval.